`MultipartField`, `FileUploadParams` and `FileMetadata` are the three classes in a file upload with the Anthropic Java SDK. A `MultipartField` wraps the content, a `FileUploadParams` receives that field through `file(...)`, and `client.files().upload(params)` sends it to the Claude API and returns a `FileMetadata`. In the code, `stream` is an `InputStream` holding a PDF.

```java
import com.anthropic.core.MultipartField;
import com.anthropic.models.files.FileMetadata;
import com.anthropic.models.files.FileUploadParams;
import java.io.InputStream;

FileUploadParams params = FileUploadParams.builder()
    .file(
        MultipartField.<InputStream>builder()
            .value(stream)
            .filename("document.pdf")
            .contentType("application/pdf")
            .build()
    )
    .build();

FileMetadata fileMetadata = client.files().upload(params);
```